# Worked example: repairing a Windows Code setup after Claude Desktop v4.16336.0

An organization runs Claude Desktop as a third-party (3P) deployment. After the update of 2026-11-03, three things stopped working on its Windows PCs.

**1. The policy file was no longer read.** IT had placed Claude Code's `managed-settings.json` in `C:\ProgramData\ClaudeCode`. The release removed the fallback that read that folder. Moving the file to `C:\Program Files\ClaudeCode`, the only folder that Claude Code itself reads, fixed it.

**2. A hook blocked calls on some PCs.** The team's `PreToolUse` hook had a command that was only a quoted path:

```text
"C:\Tools\check.exe"
```

It set no `shell`, no `args` and no `"onFailure": "continue"`. In 3P deployments, such a hook began blocking calls on PCs without Git for Windows, and the same rule covers `PermissionRequest` hooks. One remedy is to install Git and reopen Claude. Because this command is an `.exe`, the team took the other: it unquoted the path and added two fields to the hook.

```json
"args": [],
"onFailure": "block"
```

**3. New worktrees had no `.env`.** A git `post-checkout` hook had been copying the ignored file. Claude Desktop stopped running that hook when it makes a worktree for a Code session, which matches Claude Code's own worktrees, and this change was not limited to 3P. The team listed the file in `.worktreeinclude`:

```text
.env
```

Its `pre-commit` hook needed no edit, because `pre-commit` and other hooks still run for commits made in the worktree.